Users can be left with nothing to read while Claude reasons, if an application streams thinking summaries from Claude Opus 5.6 or Claude Sonnet 5.6 through the Claude API. The gap occurs because those models send the summary once their reasoning has finished, so it prints late. To display status in the meantime, the feature to use is thinking titles.